**Q: Shortest path to getting something running on Claude Managed Agents? And how do I know it finished?**

A: A minimal launch has four steps, in this order:

1. Create an agent, the config that holds the model, prompt and tools.
2. Create an environment, the place where sessions run.
3. Create a session, one running instance of the agent in that environment.
4. Send a user event, or define an outcome.

From there the agent provisions a sandbox, runs the loop, executes tools and streams events back to you. The signal that it is done is the `session.status_idle` event, which the agent emits when it finishes.